To let programs in Claude Code sessions behind a self-hosted Agent Proxy call the Claude API with another organization's key, tell the proxy that organization's full UUID. Check first that you control the organization, because allowing it lets all sessions behind the proxy send data there. The UUID goes into the comma-separated environment variable `SELF_HOSTED_AGENT_PROXY_EXTRA_ALLOWED_ORG_IDS`. Where several copies of the proxy run, each one needs the value, and a restart follows the edit.